**`aud_tenant` in Enterprise Managed Auth**

`aud_tenant` carries a tenant ID, which identifies a customer's workspace in the connector developer's product. In Enterprise Managed Auth (auto-connect for Claude connectors, on Team and Enterprise plans), it picks a workspace when several have registered the same issuer. The authorization server must refuse an identity assertion, the signed JWT that Claude presents, in two related cases. One is an `iss` (issuer) registered by several workspaces with no `aud_tenant` choosing among them. The other is an `aud_tenant` naming a workspace that hasn't registered that `iss`.